Laptops at a ride-sharing analytics team run different versions of the Anthropic CLI (`ant`), and a developer is choosing how a shared script should read session events so that it behaves the same on all of them. YAML looks attractive because it is easy to read.

For lists and streams consumed by a script, the format to use is `jsonl`, JSON with one record per line. The `yaml` form of lists and streams changes in `ant` 2.17.0 to one YAML list, so a parser written for one side of that version meets different output on the other.

```sh
ant beta:sessions:events list --session-id session_01... --format jsonl
```

YAML keeps one job. A person who wants to see a live `stream`'s events as they arrive passes `--format yaml` and leaves off `-r` (`--raw-output`). Sessions are a beta resource, hence the `beta:` prefix.